**Q: Is a modernization "certificate" just a list of test suites?**

No, tests are only part of it. In Anthropic's September 2026 guide "How to prepare for AI-driven code modernization projects," the certificate is the set of conditions every modernization change must meet, and it can also draw on reviews, scans and build checks, depending on the target. One option is that independent adversarial reviews by Claude, each run in a fresh context window, find no blocking issues. For user interfaces, the condition can be that Claude-driven computer use finds no regressions. Another requires that static analysis and security scans show no new findings. Where the target is compiled, the certificate can demand a clean build and passing type checks.